**Memory request and limit for a Claude Code self-hosted runner**

The memory request and memory limit on a self-hosted runner's container both start at 4 GiB for one Claude Code session, a value that meets the 4 GB minimum in Claude Code's system requirements. A runner is the process that runs cloud sessions inside your network, and self-hosted environments are in public beta on Team and Enterprise plans. Keep request and limit equal so the scheduler accounts for the container's full memory. At the limit, the kernel kills processes inside the container, which can end a session mid-task. The 4 GiB figure is a starting point, not a requirement.